When a hand-written HTTP request to the Claude API carries an OAuth token and comes back with status 401, one thing to try is copying what Anthropic's SDKs do. In both Python and TypeScript they attach a beta header whenever the credential is an OAuth or federation token, although the documented curl request to `/v1/messages` goes without it. The header to add is `anthropic-beta: oauth-2025-04-20`.